At a fitness company, Leila is writing an app for live Zoom classes. Some members have Zoom accounts but have never approved her app, and she wonders whether she can greet them by name and what else the app can do for them.

She can use the name. The Zoom plugin's Guest Mode example, in Anthropic's knowledge-work-plugins repository, describes these people as being in the Zoom Apps SDK's Authenticated state: Zoom users who haven't authorized the app. For them, `getUserContext` returns name and role but no personal data, and the app has only read-only context.

This state shows up as `user.status === 'authenticated'` on the result of `await zoomSdk.getUserContext()`. Anything that needs more than read-only context waits until the member authorizes the app, which Leila can request with `zoomSdk.promptAuthorize()`.